**We keep Python and TypeScript versions of our Claude browser agent. What do the timing hooks look like side by side?**

Both override `execute` on your driver for the beta browser toolset. In TypeScript the method is `protected override async execute(ctx, name, input)`, with this body:

```typescript
const started = performance.now();
const result = await super.execute(ctx, name, input);
log.info(`${ctx.toolUse?.id ?? "-"} ${name} ${Math.round(performance.now() - started)}ms`);
return result;
```

Python does the same with `time.monotonic()`:

```python
def execute(self, context, name, input):
    started = time.monotonic()
    result = super().execute(context, name, input)
    elapsed_ms = (time.monotonic() - started) * 1000
    call_id = context.tool_use.id if context.tool_use else "-"
    log.info("%s %s %.0fms", call_id, name, elapsed_ms)
    return result
```

`log` is your own logger. Either override makes the SDK count every member as implemented, so disable unserved ones in `configs`.